Normal pricing with no redemption error is a possible outcome for a Messages API retry made by code in a `limited` Claude Managed Agents cloud sandbox (beta). Ordinarily, redeeming a fallback credit from such a sandbox draws a 400 saying the credit cannot be redeemed there. One mode suppresses that response, and in it a retry that appends no assistant message runs at the normal price. That mode is best-effort mode.